**Why an unbuilt variant must not score zero**

On a criterion such as mass, where lower is better, a zero would put an unbuilt option in first place. The `trade-study-report` skill in the claude-for-manufacturing plugin therefore has to present failed and skipped variants as unevaluated. Their rows are kept, with a null document reference, no properties and a stated reason, as in this excerpt of sample variant V-006:

```yaml
status: skipped
status_detail: "Requested hole_pattern variation is not a driving parameter in the base model; see parametric_check.requested_not_driving."
document_ref: null
properties: {}
```

Both that row and its failed counterpart, V-005, appear in the worked example of the plugin's variant manifest contract.